**`fileURLToPath` for plugin paths in the TypeScript Agent SDK**

`fileURLToPath`, imported from `node:url`, turns a file URL into the path string that the TypeScript Claude Agent SDK's `plugins` option takes. Combined with `new URL("./plugins/my-plugin", import.meta.url)`, it locates a plugin directory relative to the script file itself. The result goes into the `path` field of a `{ type: "local" }` entry and should point to the plugin's root directory.

```typescript
import { query } from "@anthropic-ai/claude-agent-sdk";
import { fileURLToPath } from "node:url";

const pluginPath = fileURLToPath(new URL("./plugins/my-plugin", import.meta.url));

for await (const message of query({
  prompt: "What custom commands do you have available?",
  options: { plugins: [{ type: "local", path: pluginPath }] }
})) {
  if (message.type === "assistant") console.log(message.message.content);
}
```